Whether a user must approve the status line program in Claude Desktop on 3P depends on how the setting reaches the device. An MDM profile, the local configuration file and the Enterprise Admin Console all apply it without approval. A bootstrap server's value waits for the user's approval, unless the address of that server was set by machine-scoped device management, and `trustBootstrapDelivery` can override that default. This is what the consent-required label on `sessionStatusLine` (since version 4.4212.0) means.